**Q: Before I spend time on it, what does the first example in the Claude Cookbook memory notebook actually demonstrate? Is it a toy chat or something closer to real work?**

A: Example 1, titled Basic Memory Usage, is a code review. Its purpose is to show Claude using the memory tool to store information for future reference. In Session 1, labeled "Learning from a bug", the Python notebook loads a multi-threaded web scraper that contains a race condition bug:

```python
with open("memory_demo/sample_code/web_scraper_v1.py", "r") as f:
    code_to_review = f.read()
```

The user message explains that the scraper sometimes returns fewer results than expected and that the count is inconsistent across runs, then asks Claude to find the issue. By default the notebook runs this on Claude Sonnet 4.6 (`claude-sonnet-4-6`).